Henrik's media company uses Claude through Google Cloud, in the Anthropic-managed offering. He is the platform engineer, already working with `gcloud`, and he has been asked which user profiles exist in the organization.

The List User Profiles endpoint, `GET /v1/user_profiles`, answers that. On Google Cloud (Anthropic managed) it is reached at `claude.googleapis.com`, under a path that contains his project:

```bash
curl https://claude.googleapis.com/v1/projects/$ANTHROPIC_GOOGLE_CLOUD_PROJECT/locations/global/claudeOrganization/invoke/v1/user_profiles \
    -H 'anthropic-version: 2026-10-21' \
    -H "Authorization: Bearer $(gcloud auth application-default print-access-token)"
```

Henrik sets `ANTHROPIC_GOOGLE_CLOUD_PROJECT` to his project. The location segment is `global`, and the endpoint path `/v1/user_profiles` follows `claudeOrganization/invoke`. The bearer token in the `Authorization` header comes from running `gcloud auth application-default print-access-token`, and the `anthropic-version` header is `2026-10-21`. Without sorting parameters, the profiles are listed newest first.